A font foundry's build agent has one tool that compiles glyph sources and another that runs plug-ins sent in by freelance designers. The developer assumes each tool call gets its own sealed compartment and searches for the switch that turns this on.

The foundry hosts its own sandbox, the place where the agent's tools execute, for Claude Managed Agents, which is in beta. Anthropic secures what it operates: session and work queue integrity, multitenant isolation, and agent-context minimization. Its security boundary stops at the sandbox, though. Inside it, separating one tool execution from the next falls completely to the foundry.

Tools run with whatever permissions the foundry's process holds, so the developer designs the separation between the plug-in runs and the compiler directly. Useful starting points are a least-privilege process user and mounting only the directories the tools require.